A missing TLS client certificate used to look like a rejected model when a third-party (3P) Claude Desktop deployment was checked against a gateway that demands such a certificate. From v1.52386.0, released 2026-09-10, the result explains that no certificate acceptable to the gateway was presented by the device and that the connection therefore went untested. The clearer message comes from the app's connection test.